Code review at a secondhand book marketplace stalls on a test fixture. A reviewer sees a value starting with `chan_` in a field named for a Claude project and asks whether the author pasted the wrong identifier.

The value is expected. claude.ai has two kinds of project: classic projects and projects in the new projects experience. When the project tag endpoints respond for a project in the new projects experience, `claude_project_id` holds that project's `chan_` ID.

The marketplace's labeling tool should therefore accept a `chan_` value in `claude_project_id` and store it as the ID of a project in the new projects experience. These endpoints, which handle the tags attached to claude.ai projects, are in beta under the header `ce-project-tags-2026-10-09` and use an Admin API key.